Gradient Labs is a small company based in Europe that works in the financial services industry and uses the Claude Platform. According to Anthropic's customer case study, the company is building an AI-powered customer support platform for financial institutions. That platform follows standard operating procedures (SOPs) with the precision and reliability required in highly regulated environments.